**Q: What tools come built in with Claude Managed Agents? And can the agent use them without stopping to ask me each time?**

The built-in toolset is called `agent_toolset_20260401`. It contains eight tools: bash, read, write, edit, glob, grep, web_fetch and web_search.

Confirmation is controlled by the toolset's `permission_policy`. Setting it to `always_allow` lets the agent run these tools without a round trip to you for confirmation. In the Python SDK, this is the `tools` value passed to `client.beta.agents.create`, the beta call that defines an agent (the reusable config of model, system prompt and tools):

```python
tools=[
    {
        "type": "agent_toolset_20260401",
        "default_config": {
            "enabled": True,
            "permission_policy": {"type": "always_allow"},
        },
    }
]
```